`https://ai.azure.com/.default` is the token scope for Azure AD (Microsoft Entra) authentication with the Anthropic SDK for Microsoft Foundry (`@anthropic-ai/foundry-sdk`), the TypeScript library for the Claude API via Microsoft Azure AI Foundry. The string is passed as the second argument to `getBearerTokenProvider` from `@azure/identity`, after the credential.

```ts
import { getBearerTokenProvider, DefaultAzureCredential } from '@azure/identity';

const credential = new DefaultAzureCredential();
const scope = 'https://ai.azure.com/.default';
const azureADTokenProvider = getBearerTokenProvider(credential, scope);
```